**Q: Can Zoom Video SDK cloud recordings go straight into my own S3 bucket? I seem to remember the Claude Zoom plugin having a guide on it.**

You remember correctly. The use-case index of `zoom-general`, a skill in the partner-built Zoom plugin in anthropics/knowledge-work-plugins, lists "Video SDK Bring Your Own Storage" (`use-cases/video-sdk-bring-your-own-storage.md`), which configures Video SDK cloud recordings to write directly to your own S3 bucket.

Three other guides there deal with recordings. "Recording Download Pipeline" automates recording retrieval and storage. "Raw Recording" captures raw streams for custom recording and processing pipelines. "Recording & Transcription" manages post-meeting recordings and transcript workflows.